An audit of a Claude API eval shows that the train/test split was chosen by baseline score, and re-drawing it is a small job. Merely noting it would leave that job to the eval's owner, so the auditor re-draws the split. The same goes for randomising A/B, normalising before a comparison, pinning a seed or adding a `status` field. This practice is summed up as "offer to fix, not just flag."